The final answer, usage and total cost of a Claude Agent SDK (Python) run all arrive in the last event of the stream, as `.result`, `.usage` and `.total_cost_usd`. Earlier events carry session init metadata (`SystemMessage`), text or tool-use blocks (`AssistantMessage`) and tool-result blocks (`UserMessage`). The closing event is a `ResultMessage`, and the stream comes from `receive_response()` on an open `ClaudeSDKClient`, named `client` here.

```python
messages = []
async for event in client.receive_response():
    messages.append(event)
final = messages[-1].result
cost = messages[-1].total_cost_usd
```